Each time a teacher is hired, Lorraine in the district IT office emails an invitation to Claude by hand. She has also noticed staff creating their own separate accounts with district addresses. She wants both to stop.

Her US K-12 district's Claude for Teachers organization supports single sign-on (SSO) and automatic account creation. After the email domain is verified, Lorraine does four things:

1. Connect the district's identity provider.
2. Turn on Require SSO.
3. Turn on just-in-time (JIT) or SCIM provisioning, the two options for creating accounts automatically.
4. Turn on Restrict organization creation, so district emails can't create personal Claude accounts.

One side effect changes her routine. Once automatic account creation is on, email invitations are disabled, so she can no longer add a teacher by sending an invite.